`GET /v1/organizations/analytics/user_usage_report`, the legacy per-user token report for Claude Enterprise organizations with a `read:analytics` API key, serves data that is typically refreshed every 4 hours. Its values can be revised as late events arrive and reconciliation runs. Revisions continue until about 7 days after the end of the calendar month the usage falls in. Values for October 1, for example, can change until about November 7.